# Decision guide: fast mode or message threads for a slow Messages API application

The Messages API has two features that address different kinds of delay.

**If output takes too long to generate, consider fast mode.** On Claude Fable 5.2 and Claude Mythos 5.2, fast mode delivers up to 2.5x faster output and is billed at premium pricing. For those models it is offered in Messages API requests on the Claude API, Claude Models on Google Cloud (Anthropic managed), Claude Models on Google Cloud (Google managed), and Microsoft Foundry as a separate deployment.

**If a long conversation or agent loop sends large requests and waits for the first token, consider message threads.** With this beta feature, enabled by the `message-threads-2026-08-12` beta header, the API holds the conversation on the server. Each later request carries only the new messages, which shrinks requests and lowers time to first token. Threads are offered on the Claude API, Claude Platform on AWS, Claude Models on Google Cloud (Anthropic managed), and Claude in Microsoft Foundry.

**If turns are far apart, message threads fit poorly.** A thread expires 5 minutes after its last request, and it is deleted no more than 1 hour after its last use. A loop that makes calls in quick succession stays inside that window, while a user who replies after lunch does not.

**If you use fast mode on Claude Opus 4.8, plan a migration.** It was deprecated on October 30, 2026, with removal set for November 30, 2026. After removal, a request to `claude-opus-4-8` with `speed: "fast"` returns an error. The migration target for keeping fast mode is Claude Opus 5.5.